`CLAUDE_CODE_SUBAGENT_HISTORY` is an environment variable that controls one row of what Claude Code's `/tasks` command shows. The row is labeled **Earlier in this session**, and it lists the subagents that have ended. Setting the variable to `0` hides that row. Export it in your shell before starting Claude Code:

```bash
export CLAUDE_CODE_SUBAGENT_HISTORY=0
claude
```